**Questions owners ask about the Small Business plugin's `restock` skill**

`restock` is part of Anthropic's Small Business plugin. It relies on the `inventory-planner` skill to decide what to buy and on `ap-processor` to stage a coded memo, the record that a later bill is checked against.

**Why is an unsold item missing from the reorder?**
An `inventory-planner` rule says that items with zero velocity, meaning no sales, are never reorder candidates. They are listed as slow movers along with the cash tied up in them. No sales is a signal to stop buying, and flagging the items lets dead stock get cleared.

**An item sold nothing because the shelf was empty. Is that read as no demand?**
No. A second `inventory-planner` rule treats an out-of-stock period as suppressed demand. Counting that period as zero demand would under-order the item forever.

**Can a purchase order (PO) be produced with no email account connected?**
Yes. Without a mail connector, meaning Gmail or Microsoft 365, the PO and the vendor email are files for the owner to send by hand, and the skill counts that as a complete outcome.

**What if the accounting ledger is not connected?**
The coded memo arrives as an import file and a summary next to the PO. The three-way match of bill, PO and receiving ticket is done later by hand.

**Will it keep suggesting a schedule?**
The skill tells Claude to offer a recurring calendar block for the reorder decision only once, with Google Calendar connected and after a restock that the owner found useful. Its reasoning is that a rhythm beats a fire drill. If the owner declines or says nothing, the offer is dropped.